**Q: What does stage 2 of Claude Security's attack-surface-analysis skill hand over to stage 3?**

Stage 2, the early reachability audit in the Claude Security plugin for Claude Code, writes `handoff.md` for stage 3, following the specification in the skill's SKILL.md. The file contains:

- the pin, given in the starting instructions, to which every reachability claim is relative
- the entry points
- the authentication boundary locations, one per mechanism, with file:line
- a summary of the implemented state machine (state variables and dispatch structure)
- the security enforcement points recorded along the way
- counts of intended-early and unintended-early items
- summary numbers
- open items

Stage 3 covers how non-default configuration combinations interact.